Pasting a URL into a terminal should be the easy part of a smoke test. The maintainer of a library catalog assistant on Claude Managed Agents wants to watch reply text arrive live from the command line, but the address contains square brackets and he has left it unquoted.

The brackets belong to `event_deltas[]`, the query parameter that turns on event deltas (beta, header `managed-agents-2026-04-01`), which are live previews of agent text. `[]` is a shell glob pattern, so quote the URL whenever the request is built in a shell. Percent-encoding the brackets as `%5B%5D` also works.

With `BASE_URL` and `SESSION_ID` as his own shell variables, these are the two forms of the URL argument:

```text
"$BASE_URL/v1/sessions/$SESSION_ID/events/stream?event_deltas[]=agent.message"
"$BASE_URL/v1/sessions/$SESSION_ID/events/stream?event_deltas%5B%5D=agent.message"
```